Halfway through a long run, a report generator for a property agency hits several problems: answers get cut off, a follow-up question arrives, and the history keeps growing. Its developer has been cancelling the job and starting again each time.

The tool runner, the beta SDK helper that loops over Claude's tool calls, accepts several changes while the loop is running. The output token limit can be changed during the loop. Depending on the SDK, the developer can also append messages, retry a turn, or edit a tool result before it is first sent. Shortening the history is done by compacting the conversation.

In Ruby, after `runner.next_message` has returned, two of these changes look like this:

```ruby
runner.feed_messages({role: "user", content: "Also include rental listings."})
runner.params.update(max_tokens: 2048)
```

Content that the runner has already sent is a different matter, and editing it should be avoided because the edit can fail.